**New to the Compliance API here. Do the local and remote session endpoints have the same rate limits?**

They differ. Local sessions run on users' machines and remote sessions run in the cloud, and each kind has its own set of endpoints.

Calls to the local session endpoints count against one thing only: the shared limit of 600 requests per minute for each parent organization, which covers every `/v1/compliance/*` endpoint. Calls to the remote session endpoints count against that shared limit and also against a second request budget. The second budget is keyed to the parent organization, just as the shared one is. A remote session request can therefore get a 429 even when the shared limit still has room.